A subscriber whose Claude plan is paused, uses an unsupported currency, or was bought through the Apple App Store ends up with a separate Team plan after upgrading, under a new organization ID rather than the old one. The visible sign of this path is that the upgrade flow never offers the checkbox called "Keep your personal account separate".